Classification tasks with complex business rules and limited training data are the particular focus of one of Anthropic's Claude tutorials. A reader works through a main notebook named `guide.ipynb`, finds data files for examples and testing under `data/`, and evaluates prompts with the Promptfoo scripts under `evaluation/`. All of this material makes up "Classification with Claude," found in the `capabilities/classification` folder of the claude-cookbooks repository on GitHub.